**We route Claude for Excel telemetry to our own OpenTelemetry collector. Can I rebuild what someone did in a chat, step by step?**

Yes. Claude for M365 (Claude for Excel, PowerPoint, Word, and Outlook) sends a tree of spans, which are timed trace records, for every user turn. Put in order, those spans give you each turn's prompt and every tool call that has an `agent.tool_execution` span. The prompt sits on the turn's root span, `agent.query`, and the tool spans descend from it.

Reconstruction works in both deployment modes: Claude Enterprise organizations, and direct-provider deployments on Amazon Bedrock, Google Cloud Vertex AI, Microsoft Foundry, or an LLM gateway. Expect gaps, though. Claude's multiple-choice clarifying questions and the user's answers to them are left out.